# Worked example: locating three Claude in Chrome conversations

A user in a Claude Enterprise organization works with Claude in Chrome, the browser extension that puts Claude in a side panel. Three conversations result, and the task is to find each through the Compliance API.

**Conversation 1: a scheduled shortcut.** The user saved a prompt that runs on a schedule, and it ran on their machine. That makes it a local session. It is returned by the local session endpoints (`/v1/compliance/apps/sessions/local`) with `product_surface` equal to `claude_in_chrome`. Conversations in the classic side panel, the version that runs on the user's machine, land in the same place.

**Conversation 2: a Cowork session in the cloud.** It ran from the side panel but is a remote session, so the remote session endpoints return it as `cowork_remote`.

**Conversation 3: a chat in the unified Claude experience.** The chat endpoints return this one.

An export of `claude_in_chrome` sessions alone would find only the first conversation. Organizations can have several kinds at once, so all three belong in the export.

**The user now deletes the shortcut.** Conversation 1 was already captured, and it remains. Deleting the conversation itself would not remove it either.

**How long does it remain?** Local session transcripts last 6 years by default. If the organization has set a finite custom conversation retention period, that period applies instead.

**What changes under HIPAA readiness or zero data retention (ZDR)?** The general retention for local session transcripts is 30 days in organizations with HIPAA readiness enabled. Claude in Chrome's local sessions, however, are not captured at all while HIPAA readiness is enabled, nor while ZDR is in effect for those sessions. Had either condition held when the shortcut ran, conversation 1 would not have been captured.